**Once an async tool call has its final result, can our history-pruning code delete the original `tool_use` and that "still running" placeholder? They look like dead weight.**

Not while a later result of that call is still in the history. With async tools on the Claude API, a custom tool call gets a first result with `"status": "running"`, and later results arrive under the same `tool_use_id`. What you must keep depends on the call's state:

- While the call is running, keep the call and all its results in `messages`.
- After the call has ended, keep the call and its first result for as long as `messages` contain a later result of that call.

Pruning code that removes the call and the running result but leaves the final late result in place breaks the second rule.